**Access that widens without a warning**

After leaving release 0.17.0 or earlier of self-hosted Claude Managed Agents, a caller or agent that one of your services used to refuse may be let through. The block was a deny rule keyed to a value that has since changed, either the provider's former `http://` address or the earlier shape of `sub` in agent tokens. Prevent the first case by listing the HTTPS `issuer_url` in those rules as well. Prevent the second by keying on the `agent_id` claim, paired with `iss` when more than one issuer is trusted.